`egress.gateway.internalCIDRs` can't hold IPv6 entries once self-hosted Claude Managed Agents on Kubernetes is upgraded from 0.17.0 or earlier, because the chart refuses them. Delete those entries as part of the upgrade. Also confirm that the egress gateway reaches three destinations without that list: the Kubernetes API, DNS, and your server.